An agent whose tasks take place within webpages has a dedicated tool available on Claude Haiku 5.5. The same agent running on Claude Haiku 4.5 has no access to it, since that model lacks support for the tool. Using it therefore means moving from Claude Haiku 4.5 to a model that supports it, such as `claude-haiku-5-5`. It is called the browser use tool, and its identifier is `browser_toolset_20260801`.